**Questions and answers on "Google Cloud Next: Elevate Your Cloud With Claude"**

**What is the page with this title?**
It is an Anthropic page on claude.com, at the path /contact-sales/google-next, that asked people to meet with the company during Google Cloud Next. Its heading read "Meet with us at Google Cloud Next."

**What did Anthropic say it would show there?**
Anthropic named two themes, both of them about Claude. It said it would showcase how Claude can accelerate customer experiences from end to end, and how Claude can enhance business intelligence. These were the company's own words about what it planned to demonstrate.

**Who would a visitor have met?**
The people on Anthropic's side were described as the company's AI experts.

**Where and when were the meetings to happen?**
They were set for dedicated meeting spaces, which Anthropic described as its own, and they were to be held while Google Cloud Next was under way.

**How was the invitation worded?**
Its first sentence was: "Meet with Anthropic’s AI experts at our dedicated meeting spaces during Google Cloud Next." The sentence that followed said that Anthropic was "excited to showcase" the two themes.